**Q: Okay, so Morgan Stanley got one Claude agent working for its monthly close. What was the finance team doing next?**

It was extending the approach. As of December 18, 2026, Anthropic reported that Morgan Stanley was building more of its controllers' expertise into agents across products, processes, and financial controls, while maintaining rigorous oversight. Controllers are the finance staff who trace information across multiple systems to learn why records don't match at month-end. The agent already in production, developed with Anthropic using Claude Sonnet 4.6, builds on that expertise to help them investigate breaks, the finance term for those differences, and suggests actions for their review.